**Someone on my team created our Claude deployment in Microsoft Foundry as "US Data Zone Standard". Is that just a label, or does it change anything?**

It changes where inference runs and what you pay. US Data Zone Standard is a deployment type that Azure-hosted deployments of Claude in Microsoft Foundry can use, and it keeps inference within the United States. It is equivalent to sending `inference_geo: "us"` on the Claude API, and it carries the same 1.1x pricing multiplier.

Token usage that would be rated at $100 at standard prices is therefore rated at $110. Foundry invoices in Claude Consumption Units (CCUs) at $0.01 each, so with no negotiated discount that usage is metered as 11,000 CCUs instead of 10,000.